**Manual** mode in the Claude tab of Claude Desktop on 3P with Amazon Bedrock, version 19.39161.1 or later, asks the inference provider to review Claude's shell commands and the sub-agents Claude starts. This holds even where `autoModeEnabled` is `false`, covers scheduled task runs and chats with advanced file analysis on, and no Claude Desktop setting turns it off. Each request describes the session, with details such as folder paths and a user name. The main conversation doesn't ask on Claude 3 models (including 3.5 and 3.7), Claude Opus 4 and 4.1, or Claude Sonnet 4 and 4.5.